**Q: My CSV analysis skill gets skipped whenever people don't say "CSV." I was trying to keep the description modest. Should I be more forward?**

Yes. An Agent Skills `description` should err on the side of being pushy. Explicitly list the contexts where the skill applies, and include the cases where the user never names the domain directly. For your skill, you could add a clause such as "even if they don't explicitly mention 'CSV' or 'analysis.'"

That wording addresses requests like "my boss wants a chart from this data file," which describe the need without using your keywords. Keep in mind the opposite failure as well: an over-broad description makes the skill trigger when it shouldn't, so list contexts where the skill really does apply.